**Keep or drop the effort message for Claude Opus 4.8?**

*Opus 4.8 has no per-message effort, so I always strip that message from my fallback retry. Correct?*

Only half the time. Claude Opus 4.8 does lack per-message effort, but the right move in your own retry depends on whether you send a fallback credit token.

With no token, you're right: leave the effort message out. With a token, do the opposite and leave the message in place, even though Opus 4.8 lacks the feature.

There is one more branch to code. If the retry with the token comes back with a 400 error for that message, send it again with both the effort message and the token removed. Dropping just the message while keeping the token isn't the fix.